An engineer at a logistics firm finds a JSON file describing Zoom's current API version in an old project folder. Before building on it, he wants to know where it came from and how fresh it is.

The OpenAPI reference in the partner-built Zoom plugin (anthropics/knowledge-work-plugins) describes the official Zoom API v2 specification. It is a Swagger 2.0 JSON file named `openapi.v2.json`, kept in the github.com/zoom/api repository. Although v2 is labelled the current API, the spec for it is deprecated and was last updated in November 2018. It covers about 103 endpoints, which the reference calls a subset of the full API; Zoom has 600+ endpoints in total. If his file is this one, anything he generates from it will lack most of the API, including the Phone, Team Chat and Whiteboard APIs.